# Exercise: Find Four Bugs in This Workflow Event Loop

The Python loop below follows a Claude Managed Agents session (beta, `managed-agents-2026-04-01`) in which the agent may start workflow runs, background programs that run many agents. `message` is a `user.message` event, `call_tool` is your own function, and permission handling beyond `allow` is out of scope.

```python
open_runs = {}
client.beta.sessions.events.send(session_id, events=[message])
with client.beta.sessions.events.stream(session_id) as stream:
    for event in stream:
        match event.type:
            case "workflow_run.created":
                open_runs[event.workflow_run_id] = event.name
            case "agent.custom_tool_use" if event.evaluated_permission == "allow":
                result = call_tool(event.name, event.input)
                client.beta.sessions.events.send(session_id, events=[{
                    "type": "user.custom_tool_result",
                    "tool_use_id": event.id,
                    "content": [{"type": "text", "text": result}],
                }])
            case "session.status_idle":
                break
```

## Answers

1. **Order.** Open the stream first, and send the `user.message` inside the `with` block.
2. **Runs never close.** Add a `workflow_run.status_ended` case that calls `open_runs.pop(event.workflow_run_id, event.workflow_run_id)`.
3. **Wrong reply handling.** A result names its call with `custom_tool_use_id`; `tool_use_id` belongs to `user.tool_confirmation`. The send also needs a handler for `anthropic.BadRequestError`, since the server can refuse a result that comes late.
4. **Exit logic.** Report the work as done only when `event.stop_reason.type` is `end_turn` and `open_runs` is empty. Continue on `requires_action`, and on `end_turn` while a run remains open. Add a break for `session.status_terminated`. Write your own handling for `budget_reached`, `retries_exhausted` and `refusal`, and remember that leaving on `retries_exhausted` can abandon a turn that the server is about to begin by itself.